**Q: I just started with the TypeScript Agent SDK. When Claude saves a file, what do I get back?**

In the TypeScript Agent SDK (`@anthropic-ai/claude-agent-sdk`), the `Write` tool returns a `FileWriteOutput`. The `type` field is `"create"` or `"update"`, `filePath` and `content` describe the written file, and `structuredPatch` is an array of diff hunks. `originalFile` is a string or null. Two fields are optional, so check for them before use: the `userModified` boolean and the `gitDiff` object, whose own `repository` field is also optional.

```typescript
type FileWriteOutput = {
  type: "create" | "update";
  filePath: string;
  content: string;
  structuredPatch: Array<{
    oldStart: number;
    oldLines: number;
    newStart: number;
    newLines: number;
    lines: string[];
  }>;
  originalFile: string | null;
  gitDiff?: {
    filename: string;
    status: "modified" | "added";
    additions: number;
    deletions: number;
    changes: number;
    patch: string;
    repository?: string | null;
  };
  userModified?: boolean;
};
```